# Troubleshooting: rejected screenshots and misplaced clicks in browser use

These entries cover applications that run the browser use tool (`browser_toolset_20260801`) with a supported model such as `claude-haiku-5-5`. The executor is the application code that carries out each call. Location-based members receive a `target` in one of two shapes:

```json
{ "type": "coordinate", "x": 420, "y": 180 }
```

```json
{ "type": "ref", "ref": "ref_2" }
```

The first is a `CoordinateTarget` with integer values. The second is a `RefTarget`, naming an element that `read_page` or `find` returned. The click problems below concern the first shape.

**A screenshot or zoom image is rejected.** The API doesn't shrink toolset images for you. An image is refused if it exceeds the model's image size limits, or the stricter per-image limit that takes effect when a request holds more than 20 images. An image size that worked early in a session can therefore fail later. Resize before returning the image.

**Clicks land short of the element after resizing.** The model's coordinates refer to the image it saw. Multiply them by the inverse of your resize factor before dispatching.

**Every click is off by a fixed offset.** Check whether the executor treats positions as desktop or window positions. Coordinates are viewport pixels: the origin is the top left of the rendered page, and there's no surrounding desktop or window frame.

**Clicks go wrong after a `zoom`.** Zooming leaves the coordinate frame unchanged. Both the `region` of the zoom and any coordinates that follow it are full-viewport pixels, so don't translate them as though they were relative to the zoomed image.

**Positions drift between turns.** The toolset has no declared display dimensions, and the model infers viewport size from the screenshots it gets. Return them all at one consistent size.